A freelance consultant, Luciana, has three clients who use Bling: a woman who sells cosmetics online, a housewares merchant who sells through several channels, and a programmer who maintains a store's operations. She wants to know which of them a Claude integration for Bling is meant to serve.

All three fit the stated audience of Bling MCP, the Claude marketplace plugin that connects a Bling ERP account to Claude. Its listing names three groups: e-commerce sellers, multi-channel merchants and developers. The description applies to those who rely on Claude to manage, analyze and automate their daily business operations.

The cosmetics seller matches the first group, the housewares merchant the second and the programmer the third. The plugin's listed capabilities for that daily work cover sales and orders, inventory management, invoicing and fiscal documents, and financial health.